**Taking one team off a telemetry feed**

Priya administers her company's Anthropic organization. A telemetry destination, the place that workspaces' spans are sent to, has a list of six workspaces, and the marketing team's workspace no longer belongs on it. She was about to rewrite the whole list by hand to drop one entry.

The Claude API has a dedicated endpoint for this, Remove a Telemetry Destination Workspace:

```
DELETE /v1/organizations/telemetry_destinations/{destination_id}/workspaces/{workspace_id}
```

The call takes a single workspace off the destination's workspace list. Priya puts the destination's `tdst_...` ID and the marketing workspace's `wrkspc_...` ID into the path. Before sending it, she checks the list type: under `include` the removal stops that workspace's spans from going to the destination, and under `exclude` it starts them.